A developer maintains a hotel-booking chatbot that runs as several services, each configured with an endpoint and credentials for Claude in Microsoft Foundry. The team plans to switch from Hosted on Anthropic to Hosted on Azure, Foundry's two hosting options, and wants to touch as little configuration as possible.

Switching means creating a new deployment of the model's other hosting version, and where that deployment is created decides how much changes. Inside the same Foundry resource, the endpoint URL and authentication remain as they are. The services only need the new deployment name in the `model` parameter.

Creating it in a new Foundry resource is also allowed. In that case every service must have its endpoint and credentials updated to point to the new resource, as well as the deployment name. For the chatbot team, the same resource is the smaller change.